What should happen in the moment after a new customer clicks "Add" on a Zoom App in the Marketplace? Hannah, who maintains a scheduling tool, needs to know which address the customer goes to and what it must carry.

This is the start of the web-based OAuth flow used for the initial install, as laid out in the Zoom Apps SDK OAuth reference of the Zoom plugin in Anthropic's knowledge-work-plugins repository. The user is sent to Zoom's authorize endpoint:

```
GET https://zoom.us/oauth/authorize
  ?client_id=YOUR_CLIENT_ID
  &response_type=code
  &redirect_uri=YOUR_REDIRECT_URI
  &code_challenge=CHALLENGE
  &code_challenge_method=S256
  &state=RANDOM_STATE
```

The `code_challenge` is the challenge half of the PKCE (Proof Key for Code Exchange) pair that all Zoom Apps OAuth must use, and `code_challenge_method` is set to `S256`. The `state` is a random value that Hannah's backend validates later, when Zoom redirects the user to her `redirect_uri` with an authorization code.